**Q: Okay, I got the Chat SDK × Claude Managed Agents demo started and asked for my first brief. I honestly don't know what I should be seeing. What does a healthy run look like?**

A: A working research turn in this quickstart unfolds in a set order. An acknowledgment from the analyst appears within seconds. The activity feed, the live view of the agent's tool calls, then fills with searches for one to three minutes. After that the brief types itself out. The turn closes with a collapsed trace of the tool calls and a **Brief ready** card, which shows the turn's stats and links to the session trace.